**Does Anthropic have any training on getting people and AI agents to work together as a team?**

Yes. Claude Academy offers a course titled "Building effective human-agent teams (beta)". You can find it among the Academy's courses under that exact name. As the title says, its subject is teams made up of both humans and AI agents. Note the "(beta)" at the end of the name: Claude Academy labels this course as beta, and the label is part of the title as it appears on the course pages. If you are recommending it to colleagues, give them the full title, including the beta marking, so they know its status.